**Managed Agents tool call is paused waiting on approval. How do I answer it from Python? Nobody watches this job overnight.**

Send a `user.tool_confirmation` event to the Claude Managed Agents session. Set `tool_use_id` to the `id` of the paused tool-use event (the one with `evaluated_permission == "ask"`) and `result` to `"allow"` or `"deny"`:

```python
client.beta.sessions.events.send(
    session_id=session.id,
    events=[{
        "type": "user.tool_confirmation",
        "tool_use_id": event.id,
        "result": "allow" if approve(event) else "deny",
    }],
)
```

`approve()` is a function you write yourself, and it can ask a person or apply your own rule. For your unattended overnight run, answer `"deny"`. Never reply `"allow"` to every paused call.